**Q: My customer keeps asking for an "8D." What do the eight D's actually stand for?**

Each D is a discipline, and the root-cause-capa skill in the Claude for Manufacturing plugin lists the eight as follows:

- D1: Team
- D2: Problem description
- D3: Interim containment
- D4: Root cause
- D5: Chosen corrective actions
- D6: Implement and verify
- D7: Prevent recurrence
- D8: Close and recognize

The skill has Claude draft this format, with D6 and D8 left as structured placeholders, since D6 needs a real-world outcome and D8 needs human sign-off.